Pressing the sync button five times in a row didn't help a developer at a theater seating app. Argo CD keeps failing at the setup stage of the stack that gives Claude access to venue maps.

Recovering a Claude Enterprise MCP tunnel from a failed Argo CD setup sync has a fixed order:

1. Read the setup Job's log and correct the error it shows. If that error's fix calls for running setup again, do so.

```bash
kubectl -n mcp-tunnel logs job/mcp-tunnel-setup
```

2. Delete the setup Job, with its log, and the other objects that the sync left behind.
3. Start a new sync. If it fails immediately with the first sync's message, sync once more.

An install with another name uses that name in place of `mcp-tunnel`. Research preview tunnels need release 3.0.0 or later for this procedure.